An engineering lead has a prototype agent that handles short jobs, and her next project involves a workflow with many dependent steps that will eventually go to production. Before setting aside time for a talk, she wants to know whether it deals with that kind of work.

The claude.com webinar "Long Running Agents: How Outtake built a cyber investigator on Claude" lists three topics. The first is how Outtake uses Claude to investigate and map threat infrastructure autonomously and at scale. The second is practical patterns for building long-running agents that handle complex, multi-step workflows. The third is lessons learned from shipping agentic security workflows in production.

Her multi-step design question lines up with the second topic. The third speaks to her production plans, although those lessons come specifically from security workflows.